While reading a webhook receiver's logs, the developer of a build-reporting agent finds a strange opaque string in a JSON payload, exactly where a script had written the API key variable. They had turned body substitution off and expected the field to arrive empty.

This is how Claude Managed Agents handles `environment_variable` credentials in a vault, its credential store. The sandbox holds a placeholder for the secret, and `injection_location` lists the request parts where the real value replaces it on the way out:

```json
"injection_location": { "header": true, "body": false }
```

A placeholder in a disabled location is neither substituted nor stripped. The literal placeholder string goes to the third party in that spot, which explains the log entry. If the receiver actually needs the key in the payload, the developer updates the credential with `{"injection_location": {"body": true}}`. Otherwise the script should leave the variable out of the payload and send it in a header.